**Pathology Explorer in Claude: from slide to queryable measurement**

Owkin builds AI agents for biology, and one of them, Pathology Explorer, is available in Claude through the Owkin connector. The agent takes H&E pathology slides from the TCGA database and turns them into granular insights that a researcher can query. Its purpose is to support drug discovery and development as well as clinical research. The integration depends on Claude's ability to use remote connectors, and it is for Research Use Only.

Three kinds of work become possible in a Claude conversation once the connector is active. Cell types are detected automatically in pathology images, the tumor micro-environment can be analyzed spatially, and a hypothesis can be validated with survival analysis at the level of a whole cohort.

Cell detection covers six types: lymphocytes, neutrophils, plasmocytes, fibroblasts, eosinophils and cancer cells. Each type has two basic slide-level features. `count_{cell_type}` is the total number of cells of that type detected in the slide, and `global_density_{cell_type}` expresses how dense that type is per unit area of tissue.

Spatial analysis narrows the view from the whole tissue to three types of region: tumor, tumor core and tumor core stroma. `density_{cell_type}_in_{region}` gives the density of one cell type inside one region, and it exists for each cell type. `area_{region}` gives the area that the region occupies in the slide.

The two densities answer different questions. A researcher who asks how dense lymphocytes are across the tissue needs the global density feature. A researcher who asks how dense they are within the tumor core stroma needs the regional one.